**What to ask the old service for**

A backend developer is listing by hand what her current AI assistant knows about her so that she can retype it into Claude, and she keeps forgetting items. Claude's memory import makes the list unnecessary, because the import flow displays a recommended export prompt to give the other service. The prompt asks that service to cover:

- instructions about how to respond (tone, format, style, "always do X", "never do Y")
- personal details: name, location, job, family, interests
- projects, goals and recurring topics
- tools, languages and frameworks used
- preferences and corrections made to its behavior
- any other stored context

She pastes the result into Claude on the web or in Claude Desktop and clicks "Add to memory." Imports are experimental, and because Claude's memory focuses on work-related topics, Claude may not retain personal details unrelated to work.